Several scopes listed as requirements in a Claude Compliance API scope error are alternatives rather than a checklist. Read endpoints accept any one of them, which is why their 403 `permission_error` message prints the list after `Needed one of:`. A delete endpoint names the scope it requires after `Needed:`. In both forms the message opens with `Missing required scopes.`, and the scopes actually carried by the key in the `x-api-key` header appear after `Got:`, so the mismatch can be read from the response itself.